After a reorganization, a publisher wants its manuscript-feedback tool charged to the children's imprint, which has its own Claude organization. The tool's developer resends the approval link, but the page lists only the parent organization.

That is how Linked billing (Claude Platform OAuth, a beta that can change and might not suit production) behaves: until an unlink, the approval page offers only the organization that's already linked. To switch, unlink the customer, then send them to approve again with the same user profile and scope, this time for the other organization, and store the new `connection_id`.

Timing matters, because requests that bill the customer are refused from the unlink until you exchange the new approval's code. Begin only when someone with the Admin or Billing role in the other organization is ready to approve.